**Migration note: moving a TypeScript tool from JSON Schema to Zod**

A shipping-quote tool for the beta tool runner in Anthropic's TypeScript SDK was first written with `betaTool()`, the helper that accepts a plain JSON Schema and has no Zod dependency:

```typescript
import { betaTool } from "@anthropic-ai/sdk/helpers/beta/json-schema";

const quoteTool = betaTool({
  name: "quote_shipping",
  description: "Quote a delivery price",
  inputSchema: {
    type: "object",
    properties: {
      speed: { type: "string", description: "standard or express" }
    },
    required: ["speed"]
  },
  run: async (input) => {
    if (input.speed !== "standard" && input.speed !== "express") {
      return "Unknown speed";
    }
    return JSON.stringify({ speed: input.speed, price: 9 });
  }
});
```

The `if` statement is there for a reason. Arguments that Claude produces for a `betaTool()` tool get no runtime validation, so any check the tool depends on belongs inside `run`.

The recommended helper, `betaZodTool()`, gives type-safe definitions with Zod validation. Confirm first that the project has Zod 3.25.0 or higher, since that is the minimum version.

```typescript
import { betaZodTool } from "@anthropic-ai/sdk/helpers/beta/zod";
import { z } from "zod";

const quoteTool = betaZodTool({
  name: "quote_shipping",
  description: "Quote a delivery price",
  inputSchema: z.object({
    speed: z.enum(["standard", "express"]).default("standard").describe("Delivery speed")
  }),
  run: async (input) => {
    return JSON.stringify({ speed: input.speed, price: 9 });
  }
});
```

Little changes structurally. Each helper takes one object with `name`, `description`, `inputSchema` and `run`. The import path is new, and `inputSchema` switches from a JSON Schema object (`type: "object"`, `properties`, `required`) to a Zod schema.

Within `z.object({...})`, one chain now states three things about `speed`: `z.enum` lists the permitted values, `.default` supplies the fallback, and `.describe` carries the description. A project that cannot take on Zod can stay with the first version and keep its manual check.